**Q: Python Agent SDK: where do tool calls vs. tool results show up in the stream?**

They arrive on different message types. When you track Claude's todos, tool calls are `ToolUseBlock` items in `AssistantMessage.content`, and tool results are `ToolResultBlock` items in `UserMessage.content`. Confirm that a user message's `content` is a list before looping over it:

```python
if isinstance(message, AssistantMessage):
    for block in message.content:
        if isinstance(block, ToolUseBlock):
            self.handle_tool_use(block)
if isinstance(message, UserMessage) and isinstance(message.content, list):
    for block in message.content:
        if isinstance(block, ToolResultBlock):
            self.handle_tool_result(block, message.tool_use_result)
```

Here `handle_tool_use` and `handle_tool_result` are methods you write on your own tracker class. All four types come from `claude_agent_sdk`. Calls such as `TaskCreate` and `TaskUpdate` appear only in sessions that have the task-tracking tools.